Dreams in Claude Managed Agents are not eligible for HIPAA. A dream is an asynchronous job, in research preview on the Claude API, that combines an existing memory store with past session transcripts to produce a reorganized memory store. The ineligibility is not particular to dreams: it applies to all Managed Agents sub-features.